An online ticketing shop exposes its seat-inventory MCP server to Claude through one VM. The team wants two more hosts for availability, and an engineer is preparing to create a separate tunnel and a new set of certificates for each machine.

That extra work is unnecessary with MCP tunnels on Claude Platform, which are in research preview. A Docker Compose deployment can be replicated as it stands, because one tunnel token and one set of certificates work on every replica. For each additional VM:

1. Copy the `mcp-tunnel/` deployment directory to the host.
2. Set `TUNNEL_TOKEN` in the host environment.
3. Run `docker compose up -d`.

With programmatic access, the last two steps look like this inside the copied directory:

```bash
export TUNNEL_TOKEN=$(sudo cat data/tunnel-token)
docker compose up -d
```

Teams on the manual flow set `TUNNEL_TOKEN` to the value copied from the Claude Console.